**Comparison: Chat, Project, Skill and Connector in "Claude for Nonprofits: Moving Your Workflow Beyond Chat"**

Anthropic's webinar "Claude for Nonprofits: Moving Your Workflow Beyond Chat" sets four ways of working with Claude side by side. The table gives the webinar's own account of each.

| Step | How the webinar describes it |
|---|---|
| Chat | The quickest route to something useful from Claude, and the point at which most nonprofit teams stop |
| Project | Holds the team's grant context, so no one re-explains the program |
| Skill | Codifies the team's best prompt, so everyone gets the good version |
| Connector | Pulls donor data straight from the source instead of a pasted CSV |

The webinar attributes three costs to stopping at chat. Each conversation begins from zero, results vary with the person who writes the prompt, and what the strongest staff members figure out stays with them instead of reaching their colleagues. The Project example speaks to the first of these costs, since the program description is already in place. The Skill example speaks to the other two, since one good prompt is shared by the whole team.

To make the differences visible rather than theoretical, the main demonstration holds the input constant. A grant writing task is run four ways, through Chat, then a Project, a Skill and a Connector, with a pause at each step to name what changed. Donor data analysis then goes through the same pattern at a faster pace, which is meant to show that the pattern transfers to a second workflow.